**Q: I assumed service accounts get deleted the same way organization invites do in the Go SDK, but `ServiceAccounts.Delete` doesn't exist. What do I call, and how do I list them first?**

Service accounts in the Anthropic Go SDK have `Archive` where invites have `Delete`. `client.Organization.ServiceAccounts.Archive` takes the context and the service account ID, sends POST /v1/organizations/service_accounts/{service_account_id}/archive, and returns a `*anthropic.ServiceAccount`.

For the listing, `client.Organization.ServiceAccounts.List` takes an `anthropic.OrganizationServiceAccountListParams` query and sends GET /v1/organizations/service_accounts. What comes back is a page typed `*pagination.PageCursor[anthropic.ServiceAccount]`.

```go
// client is your SDK client; ctx is a context.Context.
var query anthropic.OrganizationServiceAccountListParams
page, err := client.Organization.ServiceAccounts.List(ctx, query)

archived, err := client.Organization.ServiceAccounts.Archive(ctx, serviceAccountID)
```

`Archive` needs no params value, and its HTTP verb is POST rather than DELETE.